**The service my agent calls wants its key in a custom header, and another takes it in the query string. Will the self-hosted Claude Managed Agents egress gateway fill in both?**

It can do the first after a configuration change, but never the second. The gateway, the proxy that replaces a sandbox's placeholder with an environment variable credential's real value, writes that value into request headers only. URLs and request bodies are never filled in.

Out of the box, `Authorization` is the sole header it handles. To permit more, name them in `egress.swap_header_names`, and include `Authorization` in the list along with them. For the Docker Compose stack, the equivalent is `CMA_EGRESS__SWAP_HEADER_NAMES` in `.env`.